Four weeks after hiring a mechanic, a bike shop owner has doubts about the repairs coming off his stand. She is tempted to say nothing and see how the season goes.

The hiring-screener skill, in Anthropic's Small Business plugin, puts a checkpoint at day 30 for this. It is an honest read on fit against the rubric that got the person hired, meaning the criteria used to choose them. The criteria stay the same, but they are now judged with evidence from actual work.

The skill's onboarding reference calls day 30 the moment to address a mismatch. It also claims that this is the moment most small and medium businesses skip and then regret at month six. The shop owner would take the original criteria, set a month of real repairs beside them, and raise any gap now.